Only Claude Enterprise organizations can manage Claude Tag Bundle credentials programmatically, because the interface for doing so is restricted to them. Bundle credentials are what Claude uses to call outside services from Slack. The interface is the Claude Tag API, which is still in beta, and the header value that identifies this beta is `experimental-claude-tag-2026-10-21`.